**Q: I'm tired of copying numbers out of a web page every month. I'd like a script that pulls each developer's Claude Code usage and cost. Is there an API for that, and which one would we use?**

Yes, Claude Code offers programmatic reporting, meaning per-user usage and cost data delivered over an API. Which API you call depends on how your organization accesses Claude Code. On Claude for Enterprise, use the Enterprise Analytics API. If your developers reach Claude Code through Claude Console, use the Claude Code Analytics API. The names are easy to mix up: despite its general-sounding title, the Claude Code Analytics API is the one for Console organizations, and Enterprise organizations should point their script at the Enterprise Analytics API.